The Claude Team plan for scientists, Anthropic's discounted Claude Team offer for academic and nonprofit research groups, carried a capacity note on its program page. According to that note, the promotional pricing had reached capacity for labs in four listed areas: Computer Science; AI/ML; Data Science and Informatics; and Software, Computer and Electrical Engineering. Anthropic encouraged labs in those fields to check back soon, as it was continuing to make updates to the program.